An astronomer no longer needs the Claude Science desktop app on his MacBook. It has closed (standalone access ended December 16, 2026, or January 8, 2027 for Enterprise) and can't be downloaded again. He wants no leftovers.

On macOS, removal takes three steps:

1. Control-click **Claude Science** in the Dock and choose **Quit**. If he started it with `claude-science serve`, he also runs `claude-science stop`.
2. Move **Claude Science** from **Applications** to the Trash. If it isn't there, he checks the **Applications** folder inside his home folder.
3. Remove the Terminal command:

```bash
rm ~/.local/bin/claude-science
```

His data remains after these steps. To remove it too, he first adds his work to Claude at claude.ai/move-claude-science, then deletes `~/.claude-science`. If the app opened in its own window, he also deletes `~/Library/Application Support/Claude Science`.